A graduate student has to hand her seminar group a short written overview of one crypto protocol by Friday, and her professor expects references behind the claims.

The Blockworks plugin for Claude has a command for this job. `/research` takes on a crypto asset, a protocol or a topic, researches it with Blockworks data, and writes a cited brief, meaning a short report that carries citations. A protocol is one of the three kinds of subject that the command handles, and the citations address her professor's requirement. Once the plugin is added from its listing in the Claude plugin marketplace, she uses this command for the protocol she was assigned:

```
/research
```